**I figured a quick "thanks, we got your message" is the safest first reply to a new lead. Isn't that what Claude drafts with the speed-to-lead skill?**

No. The gotchas file for the speed-to-lead skill in Anthropic's Small Business plugin lists the generic acknowledgement as a failure. A line like "Thanks for reaching out, we'll be in touch shortly" tells the prospect only what they already assumed, and it uses up the one moment when a real answer would have won the job. Claude is told to answer the question that was asked. The file's good example reads:

```
Hi Dana,
Yes — we cover multi-building portfolios on one service plan, and six is well
inside what we handle.
I could walk the sites Thursday morning or Friday after 1. Either work?
```